**Our system prompts took months to tune. Does the EFS storage choice have anything to do with who sees them?**

It does. With Enterprise Frontier Safeguards (EFS), in beta for customer traffic, Sealed Safety Data (encrypted copies of prompts and responses) goes to a bucket that either you or the customer holds. Who holds the key and bucket sets whether a customer might see parts of your prompts, and it also sets whom a key or bucket failure affects. Anthropic's recommendation is that you, the platform, hold both, and that a customer holds them when that customer needs their own. Customer-held storage therefore shouldn't be your default. Remember too that the bucket holder is the party whose team reviews Safety Cases.